**Bundling extensions to Claude for an organization's members**

Suppose a Claude Enterprise organization wants to give its sales team account-research instructions together with a connection to a CRM system. Both pieces can ship in one package, because skills, commands, agents, hooks, MCP servers and CLIs can be mixed in any combination. No two such packages in the same marketplace (a container for them) share a name. This package is called a plugin, and it is the object that the Plugins API inventories and manages for Claude Enterprise organizations.